# How to read and edit a telemetry destination's workspace list (Claude API, beta)

These steps apply to an `include` or `exclude` destination in the Claude API's beta Telemetry Destinations endpoints. A telemetry destination is an OpenTelemetry destination registered for an organization, and these two kinds of destination keep a list of workspaces.

**1. Read the current entries.** The list is not a part of the destination object, so it has its own endpoint. The response puts the newest entry first.

```
GET /v1/organizations/telemetry_destinations/{destination_id}/workspaces
```

**2. Add a workspace.** Send a POST with the workspace's ID as the last path segment. Each call adds one workspace.

```
POST /v1/organizations/telemetry_destinations/{destination_id}/workspaces/{workspace_id}
```

**3. Remove a workspace.** The path is the same as for adding, and the method is DELETE. Each call takes one workspace off the list.

```
DELETE /v1/organizations/telemetry_destinations/{destination_id}/workspaces/{workspace_id}
```

**4. Replace the whole list.** Instead of a series of single additions and removals, an update to the destination can swap in a complete new list.

```
POST /v1/organizations/telemetry_destinations/{destination_id}
```

**5. Stay within the limit.** The maximum size of one workspace list is 1,000 workspaces.

Check the path before sending a DELETE. The path in step 3 ends in `/workspaces/{workspace_id}` and removes one entry. The shorter path, `/v1/organizations/telemetry_destinations/{destination_id}`, deletes the destination together with its workspace list.